**"Couldn't connect to {server} because it doesn't support automatic client registration"**

Claude Desktop shows this error when a managed MCP server's **OAuth** setting is **Auto-register (dynamic client registration)** but the identity provider, the OAuth service that the server's vendor runs, requires a client that you register. The equivalent `main.log` entry says the authorization server does not support dynamic client registration. To fix it, register a public client at the identity provider with this redirect URI:

```text
http://127.0.0.1:53280/callback
```

Then set **OAuth** to **Bring your own client** and fill in **Client ID**.